A product designer has been asked to sketch how an AI agent might fit into her company's app. Slides full of architecture boxes have not helped; she wants to watch an agent-powered product running and see what comes out the other end.

The on-demand webinar "Building Agents with Claude Opus 4.8: Live Demos with Letta and Browserbase" contains two live product demos, one from each company. In them, Letta and Browserbase show how they integrated Claude Opus 4.8 into their products, and Anthropic's description promises real workflows and results. Charles Packer speaks for Letta and Shrey Pandya for Browserbase. Watching both gives the designer two separate examples of the same model, Claude Opus 4.8, built into two different products.